**Does the Zoom plugin for Claude have anything on debugging iOS apps that embed meetings?**

Yes. The Zoom plugin, which sits under `partner-built` in Anthropic's `knowledge-work-plugins` GitHub repository, includes a Meeting SDK troubleshooting guide for iOS titled "iOS Common Issues". The file path is `partner-built/zoom-plugin/skills/meeting-sdk/ios/troubleshooting/common-issues.md`.

The guide is organized around four problem areas:

1. Joining or starting a meeting fails with a generic error.
2. Delegate callbacks are missing or arrive late.
3. Audio route or interruption issues occur.
4. Regressions appear after an upgrade.

Each area comes with two or three short checks to run. The plugin itself is a Claude plugin for planning, building and debugging Zoom integrations.